`/output-style` works from mobile and web over Claude Code Remote Control from v2.1.269. Pass a style name to select it, or run it with no argument to list the styles. From those surfaces, only built-in styles can be listed and selected; to use a custom style, select it in the session itself.

```text
/output-style concise
```